**Our Claude Team plan is paid with a card that has my own name on it, but accounting wants the business name on invoices. Can we get a different name on there?**

Yes. A business on a Claude Team plan can use a name other than the one tied to its payment method. An organization Owner should go to Organization settings > Billing and, while adding or updating the payment method, check the box labeled "Use a different name on invoices". The Owner then types the company name into the "Bill to" field. Keep in mind that updates to billing details apply only to future billing cycles, so invoices that are already completed can't be changed to show the new name.